**PDF citations return page numbers only (Claude API)**

PDF citations in the Claude API use the page location format, with type `page_location`, and they have a limitation: the only location information returned is page numbers. A citation tells the developer which pages hold the passage but not where on the page it sits. To draw a reader's attention to the cited content itself, a developer can take the returned cited text and use a third-party library to match it against the contents of those pages.